**Anti-pattern catalog: request builders that break under compaction**

Each pattern below works in an ordinary Claude Messages API loop and fails once on-demand compaction is added. That beta (`compact-2026-09-04`) has the application send a `compaction` parameter, receive a signed summary block, and carry the block at the front of `messages` afterward.

**The shared defaults object.** One set of parameters, including `context_management`, is merged into every call. That field configures threshold compaction and context editing, and it can't share a request with `compaction`. Dropping it from the summary request alone may not be enough, because threshold compaction (`compact_20260112`) also can't run on any request that carries a signed block.

**The budget countdown.** The loop updates `output_config.task_budget.remaining` on each turn. With a task budget, that value produces a 400 error in two places: on the request that sets `compaction`, and on every request that includes the block. Omit it from both.

**Waiting for the tool to finish.** Async tools can leave a `tool_result` block with `status: "running"` in the history, and a request that sets `compaction` is rejected with a 400 error when `messages` contain one. Sleeping until the job completes doesn't help. The rejection continues for as long as that block remains in `messages`.

**Treating token counting as a dry run.** A builder sends the compaction payload to the token counting endpoint to validate it. That endpoint ignores the `compaction` parameter, so a successful count says little about the real request. Its one shared check is the running tool result: a counting request that sets `compaction` gets the same 400 error for that block.